**Retrying a refused Claude request from your own client**

Suppose a Claude model declines a Create a Message request, and you want the SDK to try other models one after another. The signal for that case is a response whose `stop_reason` is `"refusal"`, in any refusal category. An error returned by the original call is a different case: it reaches you unchanged and triggers no fallback. The Claude SDK component that works through an ordered fallback list on refusals only is the client-side refusal fallback middleware, currently in beta.